**Worked example: labeling the unlabeled cells with scANVI**

Suppose a combined single-cell RNA-seq object, `adata`, has raw counts in a `counts` layer, a `batch` column, and cell type labels for only some cells. scANVI, the semi-supervised extension of the scVI integration model, suits this case. The procedure below comes from the integration reference in the scvi-tools skill of Anthropic's bio-research plugin.

The labels sit in `adata.obs["cell_type"]`, and every cell lacking one carries the value "Unknown". An scVI model named `scvi_model` has already been trained with `max_epochs=200`, which is the first half of the route the reference recommends. scANVI is built from that model, told which value marks unlabeled cells, and fine-tuned for a shorter run.

```python
scanvi_model = scvi.model.SCANVI.from_scvi_model(
    scvi_model,
    labels_key="cell_type",
    unlabeled_category="Unknown"
)
scanvi_model.train(max_epochs=50)
```

Three results come out of the trained model: the latent representation, predicted labels for the unlabeled cells, and the probabilities behind those predictions, requested with `soft=True`.

```python
adata.obsm["X_scANVI"] = scanvi_model.get_latent_representation()
predictions = scanvi_model.predict()
adata.obs["predicted_cell_type"] = predictions
soft_predictions = scanvi_model.predict(soft=True)
```

To see how well integration worked, the reference places three batch-colored plots in a row: PCA before integration, a UMAP from neighbors on `X_scVI` (the latent representation stored from scVI), and a UMAP from neighbors on `X_scANVI`. With `matplotlib.pyplot` imported as `plt` and scanpy as `sc`, the figure and its third panel are made as follows.

```python
fig, axes = plt.subplots(1, 3, figsize=(15, 4))
sc.pp.neighbors(adata, use_rep="X_scANVI")
sc.tl.umap(adata)
sc.pl.umap(adata, color="batch", ax=axes[2], title="After scANVI", show=False)
```